**Q: StockPilot weekly-report skill: what makes it load?**

Its frontmatter, the block at the top of the SKILL.md file, spells that out. In the StockPilot workshop materials in anthropics/cwc-workshops it reads:

```yaml
---
name: weekly-report
description: Structure and data sources for the weekly inventory report. Load this when the task is "weekly report", "Monday report", or "summarize inventory status".
---
```

The skill is named `weekly-report`, and the description states both what it holds and when to load it. It holds the structure of the weekly inventory report and the data sources behind it. The three tasks that call for it are "weekly report", "Monday report" and "summarize inventory status".